**`add_beta()` on a compaction request in Rust**

`add_beta()` attaches a beta header to request parameters in the Claude API Rust SDK. For compaction, a beta feature, the argument is `compact-2026-01-12`. The call is needed even when `context_management` is set, since a beta field never brings its header along.

```rust
use anthropic::types::beta::messages::{
    BetaCompact20260112Edit, BetaContextManagementConfig, BetaMessageParam, MessageCreateParams,
};

let params = MessageCreateParams::new("claude-opus-5-6", [BetaMessageParam::user("Hello")], 16000)
    .add_beta("compact-2026-01-12")
    .context_management(BetaContextManagementConfig::new().add_edit(BetaCompact20260112Edit::new()));
```

The parameters are then sent through `client.beta().messages()`.